**Q: I've built response caches before. Does Claude's prompt cache store the answer and replay it when the same prompt comes in?**

What it saves is the work done on the input. Think of Claude's prompt cache as a lookup table. One side holds a piece of input content, such as a user message asking to summarize a long text. The other side holds the saved processing for that content: the tokenizing (breaking text into smaller units), the embeddings (mathematical representations of each token) and the context added from surrounding text.

The rule is roughly: "If I ever see this message again, I'll reuse this work I already did." When the same content appears in a later request, Claude reads that saved work and skips redoing it. The lookup needs an exact match of the content.